**Letting a script call your tool**

To have Claude call your tool from a script it writes, instead of asking for one call at a time, make two changes to the `tools` list in a Claude API request. Add a sandbox entry of type `code_execution_20260120` named `code_execution`, then give your own tool an `allowed_callers` list holding that same type string. Together they turn on programmatic tool calling. Below, in Python, `LIST_CLAIMS` is a custom tool dict with `name`, `description` and `input_schema`.

```python
SCRIPTS = "code_execution_20260120"
sandbox = {"type": SCRIPTS, "name": "code_execution"}
tools = [sandbox, LIST_CLAIMS | {"allowed_callers": [SCRIPTS]}]
```